**Slash commands** is a menu entry in the Code tab of the Claude desktop app, reached by clicking **+** and then **Slash commands**. Typing `/` is the keyboard route to the same thing. Either way, you can browse three kinds of items for your Claude Code session: built-in commands, custom skills, and plugin skills. A skill is a reusable prompt that you invoke when you need it. The Code tab is offered on Pro, Max, Ultra, Team, and Enterprise subscriptions.